`user_actor` and `system_actor` are the two actor types on `org_security_control_attestation_updated` activities, which record Security posture attestation changes in the Activity Feed of Anthropic's Compliance API. A `user_actor` marks a person's change, and `created_at` is then the time of that change:

```json
"actor": {
  "type": "user_actor",
  "email_address": "priya@example.com",
  "user_id": "user_01WxYzAbCdEfGhJkMnPqRsTu",
  "ip_address": "192.0.2.34",
  "user_agent": "Mozilla/5.0..."
}
```

A `system_actor` marks an automatic change, such as an `action` of `lapsed`. For those activities, `created_at` is the time of recording, which can fall after the change itself.